Value labels can sit just past the end of horizontal bars by reading each bar's length with `bar.get_width()` and placing text there with `ax.text`, formatted as `f'{width:,.0f}'`. Here `bars` is the result of `ax.barh`, called on data sorted beforehand with `df.sort_values('metric', ascending=True)` so that the chart is easy to read.

```python
for bar in bars:
    width = bar.get_width()
    ax.text(width + 0.5, bar.get_y() + bar.get_height()/2,
            f'{width:,.0f}', ha='left', va='center', fontsize=10)
```

The technique comes from the bar chart pattern in the data-visualization skill of Anthropic's Data Analyst plugin (anthropics/knowledge-work-plugins).